build-domain, part of the Timebase Atlas plugin on the Claude marketplace, designs and builds a Timebase Atlas domain ontology end to end. The ontology is made up of entity types, properties, data types and relationships. As the listing describes it, build-domain interviews the user, plans those elements, gets approval, and then writes them with the Atlas MCP tools.